`workspaces`, in the Claude API's beta Update a Telemetry Destination request, sets the new workspace scope: which workspaces the destination, an organization's OpenTelemetry export target, covers. It takes the same form as on create and can't be `null`. While the destination's list has more than 750 workspaces, the API refuses an update that changes the type or sends `workspace_ids`.